**Desktop Steward: a Claude plugin for files on the user's computer**

Desktop Steward is a plugin in the Claude marketplace, listed at claude.com/marketplace/plugins/desktop-steward, where an "Add to Claude" link accompanies its description. It lets Claude work with a person's files, and it does so through a companion program, the Desktop Steward app, on that person's own computer. The name therefore covers two things, the plugin added to Claude and the app on the computer. The listing describes the app as free and says the plugin works with it.

The listing names five kinds of work that Claude can take on through the plugin. The first concerns the files themselves, which Claude can tidy and find. The second covers PDF documents, which Claude can both fill in and sign. The third is financial paperwork, namely reading bank statements and bills. The fourth is finding deadlines, and the fifth is checking messages for scams.

Some of these jobs only involve reading, while others, such as tidying files or signing a PDF, alter what is stored on the computer. The listing says Claude works with the files "safely" and gives two specific assurances in one sentence: "Asks before anything risky, every change can be undone." The first half promises a question to the user ahead of a risky action. The second half promises that any change, once made, is reversible. Both are claims that the Desktop Steward listing makes about the plugin.